**Vital Care Finder needs my insurance plan before it will search, correct?**

No, insurance details are optional in Vital Care Finder, the Claude marketplace plugin for finding US doctors. A search starts from two things. First, you describe the type of doctor you want or the medical issue you have, so you do not need to know the name of the right specialty. Second, you give a location, as either a ZIP code or a city and state. After that, you can add an insurance carrier or a specific plan if you want to filter the results, or you can leave it out.